Issue tracking connectors in Claude Tag give Claude its own credential for a tracker such as Linear, Asana, or Jira. The recommended access for this category is read and write. With that access in place, Claude can file tickets and post status updates in the tracker, which is where the team's work lives.